Leila's calendar has her covering Contracts this week, and she worries that practice questions will wander across topics she hasn't touched in a month. The `/law-student:bar-prep-questions` skill, in the law-student plugin of Anthropic's claude-for-legal repository, takes her calendar into account. If a student has a study schedule, Claude is told to weight questions toward whatever is on it for the current week. The skill's stated reason is short: "Fresh material gets drilled." This weighting applies only when a schedule exists. The skill loads `~/.claude/plugins/config/claude-for-legal/law-student/study-plan.yaml` if that file is present; it is written by the plugin's `study-plan` skill and shows which subject is scheduled for the day.